**Worked example: formatting a segment analysis**

A single table in a financial data pack often holds both money and counts. Rule 5 of the datapack-builder skill, which belongs to Anthropic's Investment Banking plugin and guides Claude in building such Excel workbooks, says that each metric in a mixed table gets its own appropriate format. The skill illustrates the rule with this table:

```
Segment Analysis, 2022, 2023, 2024
Retail Revenue, $50.0, $55.0, $60.0
  Stores, 100, 110, 120
  Revenue per Store, $0.5, $0.5, $0.5
```

**Retail Revenue** measures money, so Rule 1 applies and the row carries a $ sign. That rule gives `$#,##0.0` for millions and `$#,##0` for thousands. It covers revenue along with items such as sales, EBITDA, cash, debt and capex. A negative amount in a currency row would be written $(123.0) and never -$123.

**Stores** counts things, so Rule 2 applies. The format is `#,##0` with commas and no $ sign, the same treatment given to units, locations, employees, customers, square feet, properties and headcount. A negative count would appear as (123), consistent with the rest of the table.

**Revenue per Store** returns to currency, because per-store metrics use $. This row is also derived from the two above it: $50.0 across 100 stores gives $0.5. Rule 6 requires all subtotals, totals, ratios and derived metrics to be formulas and never hardcoded values, so these three cells would hold formulas rather than a typed 0.5. The skill's stated reasons are that formulas ensure accuracy and allow dynamic updates.